**Create key**, in the **Keys** section of claude.ai's API settings, starts a new Enterprise Admin API key for a Claude Enterprise organization. To reach the button, sign in to claude.ai and open **API** under **Organization settings**, or go to https://claude.ai/admin-settings/api-access. Give the key a name, select its scopes, and click **Create**. When `delete:compliance_user_data` is one of the selected scopes, a further click on **Confirm and create key** is required.